**What URL formats can I use when I tell Claude which website my MCP App puts in an iframe?**

An MCP App in Claude declares the sites that its view embeds in `_meta.ui.csp.frameDomains`, where a view is one rendered instance of the app's UI. Every entry has to be an `https` origin, written in one of three ways:

- An exact origin, such as `https://editor.example.com`, matches that host on the default HTTPS port.
- An origin with a port, such as `https://editor.example.com:8443`, matches that host on that port.
- A subdomain wildcard, such as `https://*.example.com`, matches hosts below `example.com` at any depth. A custom connector, which a user adds to Claude by URL, can't use this form.

This declares one exact origin:

```json
{
  "_meta": {
    "ui": {
      "csp": {
        "frameDomains": ["https://editor.example.com"]
      }
    }
  }
}
```